The Messages API is the Claude API entry under which Anthropic offers OpenAI SDK compatibility, and its status there is Available for all models. OpenAI SDK compatibility is a layer that lets an official OpenAI SDK send requests to Claude once the base URL, API key and model name are changed. No Claude model is excluded, so `claude-fable-5-2`, `claude-sonnet-4-6` and `claude-haiku-4-5-20251001` can all be named in a request. Anthropic intends the layer mainly for testing and comparing model capabilities, and does not consider it production-ready for most use cases.